When leadership asks what a rollout has returned, an administrator can point to the workflows that now run on Claude, the named wins from each cohort, the hours per week that users report having re-allocated, and a comparison of cost against value. These four measures answer the third success question for Claude Cowork, "Is it paying off?", which follows the questions about whether and how deeply people use it.